**Q: We read a memory, decide it's stale, then delete it. What if something rewrites it in between? Can the delete be made conditional?**

Yes. The beta Delete a Memory endpoint in the Claude API accepts an optional query parameter, `expected_content_sha256`. Supply a hash written as 64 lowercase hexadecimal characters, and the memory is deleted only when its current `content_sha256` matches that hash. On a mismatch, the request fails with HTTP status 409 and nothing is removed.

```bash
curl "https://api.anthropic.com/v1/memory_stores/$MEMORY_STORE_ID/memories/$MEMORY_ID?expected_content_sha256=$CONTENT_SHA256" \
    -X DELETE \
    -H 'anthropic-version: 2026-10-21' \
    -H 'anthropic-beta: agent-memory-2026-07-22' \
    -H "Authorization: Bearer $ANTHROPIC_API_KEY"
```

Here `$CONTENT_SHA256` holds the hash you expect the memory to have.